`/v1/agents`, `/v1/sessions` and `/v1/environments` are the endpoints covered by the data handling status of Claude Managed Agents (beta). That status is not eligible for HIPAA and not eligible for zero data retention (ZDR). For ZDR there is a single exception, which is self-hosted Managed Agents under Legacy ZDR.